The board of a community food bank meets tomorrow, and its coordinator, Hanne, would like members to click through a dashboard of monthly donations. She can say clearly what it should show, but she does not want to write the program herself.

With the Plotly Cloud plugin from the Claude marketplace, her part is the description. She tells Claude what dashboard or data app she wants. The plugin's listing says that Claude then writes the code, deploys it to Plotly Cloud, and returns a live URL that she can open and share in seconds. The result is a Plotly Dash app, an interactive data app. For Hanne this means describing the dashboard in the chat, opening the link that comes back, and passing that link on to the board members.